**Q: Once the Common Room weekly briefing has my list of meetings, what does it actually look up about each one, and in what order?**

Two kinds of research are called for, and they run in parallel. For each external meeting, the weekly-brief command in the partner-built Common Room plugin (in Anthropic's knowledge-work-plugins repository) tells Claude to run account research and contact research on the attendees. The third step of `commands/weekly-brief.md` reads:

```
3. For each external meeting, run account research and contact research on attendees in parallel.
```

External meetings here are calls with customers, prospects or partners, since internal meetings are filtered out earlier. After the research step, Claude is told to compile everything into a single weekly briefing with a section for each meeting.